Output from a Python program that streams Claude's thinking summary over the Claude API reads in this order when Claude thinks: the label `[thinking]`, the summary, the label `[text]`, and the answer. The request has `display` set to `"summarized"`. Neither label is hard-coded, since both come from the block's own type, `event.content_block.type`, printed whenever a `content_block_start` event announces a new block:

```python
match event.type:
    case "content_block_start":
        print(f"\n[{event.content_block.type}]")
```